Get Current Organization (`GET /v1/organizations/me`) appears in the beta part of the Claude API reference. Its return type is a `BetaOrganization` object, which holds information about the organization associated with the authenticated API key. A developer searching the reference for this endpoint should look among the beta pages, under the title Get Current Organization.